A translation service is moving its document pipeline to Claude Opus 5.6 on Amazon Bedrock and wants Anthropic's enterprise safeguards in place. The developer's plan begins with creating storage for prompts and responses, and he wonders whether that step is needed for this model at all.

It may not be. Enterprise Frontier Safeguards (EFS) on Amazon Bedrock, in beta, normally goes live only after the customer connects its own Amazon S3 bucket. Claude Opus 5.6 has a conditional exception: when AWS confirms that zero data retention is on for that model, no bucket is needed for it.

The order of work changes accordingly. Ahead of any EFS setup, he checks how data retention works for Claude Opus 5.6 on Bedrock and asks AWS whether zero data retention is on. The bucket leaves his plan for that model only once AWS has confirmed it.